**Q: I've written legal prompts for years and usually trust the model on statutes. For a back-pay skill in Claude for Legal, what has to be spelled out?**

The contributing guide for anthropics/claude-for-legal says an FLSA (Fair Labor Standards Act) back-pay computation should not get the regular-rate formula right only because the model happens to remember §207(e). The skill should have its own §207(e) checklist that forces four things into every answer:

- the inclusions
- the 0.5× vs. 1.5× posture
- the liquidated-damages doubling
- the statute-of-limitations (SOL) lookback

This is one of the guide's examples of putting behavior directly in the SKILL.md, the file of step-by-step instructions for a single skill, so that the skill carries the knowledge it needs.